**Q: My code isn't on my laptop at all, it lives on a cloud VM. How do I get Claude Code working against it? Bonus if I can shut the lid and walk away.**

There are two ways. One is to run the Claude Code CLI on the VM itself. The other is an SSH session from Claude Desktop:

1. Add an SSH connection.
2. Start a session from the **Code** tab in Claude Desktop.
3. Pick your remote machine.

Claude then runs on that machine. Any machine that you can log in to with `ssh` qualifies, including a dev box or a cloud VM like yours. As for the bonus, SSH sessions are also a good fit for tasks that can keep running after your laptop is closed.